**Questions and Answers: The Skills in the Legal Plugin for Claude**

*Which skills does the marketplace listing for the Legal plugin show?*
It shows six: `brief`, `compliance-check`, `legal-response`, `legal-risk-assessment`, `meeting-briefing` and `review-contract`. Each is a named capability for a particular kind of legal task.

*What does `compliance-check` examine, and what does it return?*
The skill runs a compliance check on something that has been proposed, which may be an action, a product feature or a business initiative. It surfaces three things: the regulations that apply, the approvals that are required and the areas of risk.

*How does that differ from `legal-risk-assessment`?*
Where `compliance-check` surfaces risk areas for a proposal, `legal-risk-assessment` assesses and classifies legal risks using a severity-by-likelihood framework with escalation criteria. Its stated uses include evaluating contract risk, assessing deal exposure and classifying issues by severity.

*Which skill helps before a compliance review meeting?*
That is `meeting-briefing`. It prepares structured briefings for meetings with legal relevance, and compliance reviews are named as one such meeting together with contract negotiations and board meetings.

*Does `meeting-briefing` stop once the briefing is written?*
No. The skill also tracks the action items that come out of the meeting.

*Can the results be used without review?*
The Legal plugin's listing says that all outputs should be reviewed by licensed attorneys.